A cron job at a small trivia-app studio adds up Claude charges and emails the founder when the month looks expensive. The studio also expects a traffic surge from a TV tie-in. It uses Claude Platform on AWS, the Claude API that Anthropic operates through AWS accounts.

Both needs are handled in the Claude Console with the Admin role. On the **Spend limits** page, an Admin can set monthly limits for the organization and for its workspaces, the containers that requests target. On the **Rate limits** page (`platform.claude.com/spending/rate-limits`), an Admin clicks **Request higher limits** and fills in the form, including the models and the peak input and output tokens per minute. Anthropic manages rate limits directly, not through AWS quota systems.

Invoices come from a different place: AWS Marketplace manages invoicing. Cost breakdowns are on the Console's **Cost** page.